**Shouldn't the API give me OpenTelemetry spans for tool calls?**

*I figured Anthropic traces every tool the agent runs. With Claude Managed Agents on a self-hosted sandbox, I see none for bash or file operations.*

For tools that execute in your own sandbox, the API produces no tool spans. They come from the SDK environment worker, available in Python, TypeScript and Go, which emits them from its own process. Each work item gets one `anthropic.environment.work` span, and the tool spans sit underneath it.

Two conditions have to hold before anything appears. A tracer provider must be registered in the worker's process, and the sandbox must be able to reach your tracing backend over the network, which depends on the egress that you allow.